Late on a Friday, Ravi realizes that the bulk grading job he sent to Claude uses the wrong rubric. He has only a terminal, his API key and the batch's ID.

One curl command against the Claude API's Cancel a Message Batch endpoint handles it. The request is a POST with no body:

```bash
curl https://api.anthropic.com/v1/messages/batches/$MESSAGE_BATCH_ID/cancel \
    -X POST \
    -H 'Content-Length: 0' \
    -H 'anthropic-version: 2026-10-21' \
    -H "Authorization: Bearer $ANTHROPIC_API_KEY"
```

Ravi sets `MESSAGE_BATCH_ID` to the ID of the Message Batch and `ANTHROPIC_API_KEY` to his key. The `Content-Length: 0` header declares the empty body. He can do this any time before the batch's processing ends. The batch then moves to `canceling`, and non-interruptible requests in progress may still finish.